Two scripts in Marta's repository remove old revisions of skills, and they name revisions differently. The older one passes long numbers such as "1759178010641129", while the newer one passes IDs. She has inherited both and wants to know which is correct.

Both can be, depending on a header. In the Claude API's Delete Skill Version endpoint, `DELETE /v1/skills/{skill_id}/versions/{version}`, the `version` path parameter is a string that identifies the skill version by its version ID. The exception is a request that carries the `skills-2025-10-02` beta header, which addresses versions by their Unix epoch timestamp instead. A value like "1759178010641129" is such a timestamp.

Marta should check each script's headers. Where `skills-2025-10-02` is sent, the timestamp belongs in the path. Where it is absent, `version` takes the version ID.